`agent_toolset_20260401` is the type of the prebuilt toolset in Claude Managed Agents, the hosted service in which Anthropic runs the agent loop. The toolset bundles eight tools: `bash`, `read`, `write`, `edit`, `glob`, `grep`, `web_fetch` and `web_search`. A developer adds it to the agent config, the reusable and versioned definition that holds an agent's tools, skills, model and system prompt.